Everything in a nonprofit's grant-finding tool happens in single file: database lookups, then research on each funder, then the next client's job. The developer wants to run more of it at the same time on the Claude API.

Concurrency shortens the wait at three levels, and each has its own limit.

- **Tool calls.** Independent read-only calls, like the database lookups, can run concurrently. Near-instant tools are skipped, and tools with side effects or a required order need care.
- **Subagents.** Independent subtasks, like one funder each, can go to subagents side by side. Each reads its own context, so cost can rise, and requests sent together don't share a cache.
- **Tasks in a job.** Independent tasks, like separate clients, can run concurrently when the job must finish sooner. Rate limits then become the bound.

The developer tries each level alone against the current setup before combining those that helped.